**Q: I'm fairly new to the Anthropic Terraform provider. I assumed that a Claude Tag channel's instructions get traced back to one single level, the same way its model does. Is that how it works?**

No. In the `anthropic_beta_claude_tag_slack_channel` data source of this public beta provider, `sources.model` names one settings level, but `sources.instructions` is a list. Several levels can contribute text to `instructions`, and the list holds every one that does. The order runs broadest first, which is also the order in which their text is joined. When no level contributes any text, the list is empty.

Each entry uses the same six read-only nested attributes that the other sources use: `default`, `slack_channel`, `slack_default`, `slack_grid_channel`, `slack_parent_channel` and `slack_workspace`.